**Configuring Claude Desktop artifacts without MDM**

A deployment that configures Claude Desktop through a local file or Bootstrap, with no MDM profile, writes the Beta artifact settings from v7.37095.0 (2026-11-24) as nested JSON. This example allows Artifacts and Design but not Slides:

```json
{
  "artifacts": {
    "enabled": true,
    "designSystemPlugins": ["<string>"],
    "design": { "enabled": true },
    "slides": { "enabled": false }
  }
}
```

Design and Slides each get their own object with an `enabled` field, while the design systems setting is an array of strings. Read from top to bottom, the equivalent flat MDM names are `artifactsEnabled`, `artifactsDesignSystemPlugins`, `artifactsDesignEnabled` and `artifactsSlidesEnabled`.